**Q: What most often goes wrong with consistency when a differentiated lesson gets revised?**

Stale prose, according to Anthropic's k12-lesson-differentiation skill, which calls it "the most common consistency failure." The term refers to sentences that still mention the old context, names or numbers after a change has been made. For that reason the skill doesn't let a revision stop at the edit to `differentiation.json`, the baseline file behind the whole set. After editing it, Claude is told to re-read every document, meaning the teacher plan and all three tier documents, and fix every sentence that still carries the outdated details.